**Last time I touched file management in the Claude API it needed a beta header, and we're also weighing a move to Bedrock or Vertex. What's the situation for TypeScript?**

The header is no longer needed, because the Files API is out of beta. With `@anthropic-ai/sdk` 0.119.0 or later, call `list`, `retrieveMetadata`, `delete` and `download` on `client.files` and leave out the older `files-api-2025-04-14` header:

```typescript
import Anthropic from "@anthropic-ai/sdk";

const client = new Anthropic();

const meta = await client.files.retrieveMetadata("file_011CNha8iCJcU1wXNR6q4V8w");
```

Check your installed SDK version first, since 0.119.0 is the minimum for this form. The platform move is a real constraint: the Files API is not available on Amazon Bedrock or Google Vertex AI, so these four calls can't be used there.